**Decision guide: choosing a checkout handoff in Claude Commerce Agents**

The shopping agent in Anthropic's anthropics/commerce-agents repository does not complete purchases. Its `checkout` tool renders the cart, and the agent's part ends there; no code in the repository places an order or takes payment. A deployment decides where the checkout card sends the customer, and there are three choices.

**Is checkout a route inside your own app?** The card links to that route. This is the default, so you implement nothing.

**Does your platform use hosted checkout, because the cart API cannot take payment server-side?** The card opens the platform's hosted checkout URL. Implement `checkout_handoff` so that it returns the URL for this particular cart.

**Do you run a marketplace whose sellers each check out separately?** The card shows one link per seller. Have `checkout_handoff` return one entry for each seller.

Whatever `checkout_handoff` returns is attached to the card's payload by the executor once the model's call has been made. Because of that ordering, the URL never passes through the model. The cards in the repository's examples link only `https` URLs.

Two related practices apply around checkout. Payment happens outside the conversation, so when it completes the host should queue an app event on the session; the next turn reads the event and learns the outcome. The same mechanism covers other off-conversation steps, such as a verification code. And where the platform deduplicates a write, the backend should send an idempotency key made from the session id plus a hash of the cart lines.